An MCP server that gains or loses a tool partway through a conversation can affect replayed reasoning even though the client's stored messages are untouched. Whether it matters depends on the model that wrote the thinking blocks: for Claude Fable 5.1 and Claude Opus 5.5 the change is not an edit, and for Claude Fable 5.2 it is. Teams using preserved thinking on any model should either run a test of the integration or, where supported, pin the tool list that the MCP connector uses.